A museum's collections developer has built an MCP server with one tool that searches items and another that fetches a single item. Claude keeps misusing them, and the rule he wants to convey, search first and fetch second, spans both tools and does not fit in either tool's description.

The place for such a rule is the server's `instructions` string, one line of config that lands directly in Claude's system prompt. It is meant for tool-use hints that don't fit in individual tool descriptions. The server-capabilities reference of the `build-mcp-server` skill, in the `mcp-server-dev` plugin of anthropics/claude-plugins-official, calls it "the highest-leverage one-liner in the spec" and advises: "If Claude keeps misusing your tools, put the fix here." Its example matches his case:

```python
mcp = FastMCP("my-server", instructions="Always call search_items before get_item — IDs aren't guessable.")
```